Changing how the Code tab looks in the Claude desktop app became possible through a mechanism that already existed. The same mods that could previously modify what Claude Code does gained control over the tab's appearance too. Anthropic described this addition in its changelog under the heading "Theme Claude Code on desktop", writing that mods "can change how the Code tab looks too."